**Example: `options` and `timeoutMs` in a Claude Code mod test**

This `test()` call from `claude-code/testing` targets a Claude Code mod whose manifest declares a `greeting` value in `userConfig` and whose `/hello` command replies with it. It sets `greeting` to `yo`, allows 10 seconds, runs the command and checks the reply text. The mod loads on the first call on `$`, so its `register` function gets `{ greeting: 'yo' }` along with the manifest's other defaults.

```typescript
import { expect, test } from 'claude-code/testing'

test('greets with the configured word', { options: { greeting: 'yo' }, timeoutMs: 10000 }, async ($, on) => {
  const answer = await $.command.run({ command: 'hello', args: '' })
  expect(answer.text).toBe('yo')
})
```